Priya runs a small team that ships a Model Context Protocol (MCP) server. She hears that three protocol features are being phased out and starts blocking off a sprint to rewrite message handling before anything breaks.

The proposal she heard about is SEP-2577, "Deprecate Roots, Sampling, and Logging", created 2026-04-14 and now Final. It specifies three changes. The deprecated features get `@deprecated` annotations in the schema, their documentation pages get deprecation notices, and the wire-level protocol does not change during the deprecation period. Her server's messages keep working as they are, so the emergency sprint is unnecessary and she can plan a migration at her own pace.

Deprecation starts in the specification version that includes the proposal, which it expected in June 2026. Because a Final SEP is a historical record, Priya checks the current MCP specification and changelog for authoritative requirements.